**Briefing: the Novu plugin in the Claude marketplace**

Novu is a plugin listed in the Claude marketplace, at claude.com/marketplace/plugins/novu. It provides skills for building multi-channel notifications with Novu, meaning notifications that go out over more than one channel.

The listing names seven areas of work that the skills cover. They can be read in three groups.

**Shaping a notification.** The plugin has skills for designing notification workflows and for authoring Dashboard step content. It also covers defining workflows in code, which is done with the `@novu/framework` package.

**Sending and receiving.** Other skills deal with triggering notifications and with managing subscribers and preferences. Adding Novu's in-app Inbox is covered as well.

**Connecting an agent.** The last item in the listing is a skill area for connecting a Novu managed agent to a channel.

Workflows appear twice among the seven areas: once as something to design, and once as something to define in code. The only package that the listing names is `@novu/framework`, and it is named in connection with code-defined workflows. The agent that the listing mentions is described as a Novu managed agent, and the task attached to it is the connection to a channel.